The `diagnostics` request object is how a Claude API request opts in to cache diagnostics, the feature that identifies where consecutive prompts diverged. Its presence causes the API to store a fingerprint (hashes and token-count estimates) of the request; when it is omitted, nothing is stored. Send it on every turn of a conversation, since a turn that lacks it leaves no fingerprint for a later request to be compared against.